Sometimes neither a different sign-in nor the organization's Remote Control toggle clears the Claude Code error "Remote Control is disabled by your organization's policy". That is the case when a settings key is blocking Remote Control, the feature for continuing a local session from a phone or browser. The error text then mentions `disableRemoteControl`. Delete that key from your own settings files, or contact your administrator when the key comes from managed settings.